A fitness-coaching company runs its agent server on a cluster in production and on a single container host for staging. A developer has to change the same option in both and can't tell which file it belongs in.

In self-hosted Claude Managed Agents, the location of server settings depends on the platform. On Kubernetes, they go under `server.config` in the server values file, `cma-server-values.yaml`. On Docker Compose, they go in `compose.config.yaml`. For example, `workflows.enabled` in 0.20.0 would be set under `server.config` for production and in `compose.config.yaml` for staging.

Kubernetes has a second category, chart values, and these go outside `server.config`. In the upgrade guide's per-release changes, items marked Kubernetes name chart values. During an upgrade, the developer normally makes these edits in the new release's copies of the files.